**`resume` and `forkSession` / `fork_session` (Claude Agent SDK)**

`resume` is the Claude Agent SDK option for continuing a stored session, and it has the same name in TypeScript and Python. `forkSession` (TypeScript) or `fork_session` (Python) is the option for branching a session. Both belong to the SDK's sessions feature. Claude Code reads the working directory, set with `cwd`, to determine which project a stored session belongs to.